An object under `slab/` stays in a customer-owned Amazon S3 bucket as long as any of its contents is still within the retention period, under Enterprise Frontier Safeguards (EFS, in beta) on Claude Platform. Buckets that use `safeguards-data/` follow identical deletion and version-protection rules for the matching prefixes inside it. When Anthropic does remove an object from `slab/`, or one from `media/`, it acts through the maintenance role.